A marketing analytics vendor lets each agency customer upload scripts that an agent then runs. The scripts are unvetted, and the vendor's architect must decide how to lay out the cloud account so that one agency's workload stays away from another's. The candidates are many workspaces in a single project, or many projects.

For self-hosted Claude Managed Agents (beta) on Claude Models on Google Cloud (Anthropic managed), the answer is a separate Google Cloud project for each untrusted workload. The worker, which on this platform the vendor writes itself to call the Environments Work endpoints, has an IAM role that covers every workspace in its project. Extra workspaces in the same project would not narrow its reach.

The architect therefore provisions one project per agency. Within each, tool calls should run where they can't reach the worker's cloud credentials or the cloud metadata server.